**Q: Zoom Plugin newbie here. If I don't know which skill I need, I begin with the start skill, correct?**

Correct. Among the primary entry skills of the Zoom Plugin (partner-built/zoom-plugin in anthropics/knowledge-work-plugins), `skills/start/SKILL.md` is the default routing entry point. A skill here is a workflow defined in a `SKILL.md` file, and routing means directing your request onward to a suitable path. The plugin's README lists this skill as the `/start` slash workflow and describes it this way: "Start with a Zoom app idea and get routed to the right product and build path". The other entry skills are narrower, covering planning, OAuth setup, building, debugging and MCP.